Wind-turbine technicians dictate findings on laptops with patchy mobile coverage, and Claude turns them into inspection reports. Some saved reports stop mid-sentence, and nothing marks them as unfinished.

An interrupted Claude API stream may leave the application with incomplete content. Streaming code should therefore handle partial responses and set timeouts that suit the application. With the Python SDK, the app can treat on-screen text as provisional and save only the final message:

```python
try:
    with client.messages.stream(
        model="claude-opus-5-6",
        max_tokens=64000,
        messages=[{"role": "user", "content": f"Write a report from: {notes}"}]
    ) as stream:
        for text in stream.text_stream:
            print(text, end="", flush=True)
        report = stream.get_final_message()
    save_report(report)
except anthropic.APIConnectionError:
    print("\nConnection lost. The text above is incomplete. Please retry.")
```

`notes` and `save_report` belong to the app. When the connection fails, `save_report` never runs and the technician is told. The timeout value depends on how long technicians can reasonably wait on site.